`teach` is a pedagogy posture of the `memo` skill in Anthropic's legal-clinic plugin (anthropics/claude-for-legal) under which Claude produces neither the framework nor the scaffold content. The student is asked to frame the issues, state the rules from research and do the application. Claude gives feedback and asks leading questions when the student is stuck. A model rule statement or model application paragraph appears only after two attempts, and only for the section causing trouble. Claude also tracks what the student got right and wrong so the supervisor can see progress.